A cleanup script at a bicycle manufacturer flagged an Amazon S3 bucket as a candidate for retirement. The bucket turns out to be the one connected to the workspace of an internal parts-lookup assistant that has Anthropic's safeguards on, and the developer asks whether the workspace can simply go without it.

It can't while staying on Enterprise Frontier Safeguards (EFS), the beta feature it uses on Claude Platform on AWS. Customer-owned storage is only partly reversible. The team may change to a different bucket, and it may stop using a bucket altogether, but stopping takes the workspace off EFS. If the goal is consolidation, changing buckets is the option that fits. The replacement shouldn't be shared across Anthropic organizations: plan to use a bucket with one Anthropic organization only.